While testing a login restriction, Dmitri found that his editor held him to the required account type, but typing `/login` in the terminal seemed more like a suggestion. He wondered whether his configuration was half broken.

Claude Code's login paths treat `forceLoginMethod` differently. That setting restricts the kind of account people use: `"claudeai"`, `"console"` or `"gateway"`. Four paths apply the restriction: the VS Code extension, the Agent SDK, the `claude setup-token` command and `/install-github-app`.

The terminal's interactive login screen is the exception. Reached through `/login` or first-run onboarding, it can pre-select the configured method without enforcing it. What Dmitri observed is consistent with a working setup, and his test plan should cover each path separately. If his goal is keeping claude.ai logins inside one organization, he should set `forceLoginMethod` in managed settings and pair it with `forceLoginOrgUUID`.